### How a client knows what a custom tool call expects

Receiving a custom tool call from a Claude Managed Agents session is not, alone, permission to execute it. Some calls are cleared: run them and send the output back. Others wait for a decision: post a `user.tool_confirmation`, then run the tool and report its output if the decision was yes. The rest are denied, and the server responds to those without any help from the client. The value that separates these cases is `evaluated_permission` on the `agent.custom_tool_use` event, where `"allow"` marks the first group and `"ask"` the second. Python clients need `anthropic` 2.19.0 or later for custom tool permission policies.